The change-request skill in Anthropic's Operations plugin includes three tables in its template for carrying out and approving a change. Implementation Plan has the columns Step, Owner, Timeline and Dependencies. Communication Plan has Audience, Message, Channel and Timing. Approvals Required has Approver, Role and Status, and its sample row shows the status as Pending:

```markdown
| Approver | Role | Status |
|---|---|---|
| [Name] | [Role] | Pending |
```